**Coming from the "send a 'please continue' message" school: those outputs always needed splicing. How much splicing code do I need with Resumable Messages?**

You need none at the block level. Resumable Messages, a beta feature of the Claude API enabled with the `resumption-2026-10-08` header, let one assistant turn span several requests. When a pause interrupts a block, such as a `text` block, the API replays that block when you resume. Once the block completes, it arrives in `content` whole, carrying its output from every request of the turn: the part written before the pause and the part written after it. Your code collects complete blocks across responses, but it never joins two parts of the same block. This holds even if the block was interrupted more than once.